**My dashboard should always show the freshest Claude usage numbers. Do I have to work out the end date myself on every run?**

No. On the Claude API's Get Activity Summaries endpoint, `GET /v1/organizations/analytics/summaries`, `ending_date` is optional. Leave it off and it defaults to the day after the most recent available day. Because the end of the range is exclusive, the final entry then covers the newest day that has data.

When you do set it, use a UTC date in YYYY-MM-DD form, no later than today. Watch the total length as well: the span from `starting_date` to `ending_date` may be 366 days at most. The endpoint is for Claude Enterprise organizations and needs a key with the `read:analytics` scope.